**How to open a new matter with the ip-legal plugin**

These steps apply to the matter-workspace skill in the ip-legal plugin of Anthropic's claude-for-legal repository, with matter workspaces enabled. A workspace keeps one matter's context apart from the rest.

1. **Choose a slug.** The slug is the matter's short name, written in lowercase with hyphens, such as `acme-trademark-2026` or `zenith-dmca`.

2. **Run the command.**

```
/ip-legal:matter-workspace new zenith-dmca
```

The skill tells Claude to begin by reading the practice-level CLAUDE.md (the practice profile) and then to dispatch on the first token of `$ARGUMENTS`, which here is `new`.

3. **Pass the slug check.** Claude is instructed to confirm that the slug is absent from both `matters/<slug>/` and `matters/_archived/<slug>/`. If the slug is reused, Claude is to ask you for a different one.

4. **Answer the intake interview.** It has seven items: the client, the counterparty, the matter type, the confidentiality level, the key facts in 2–5 sentences, any matter-specific overrides to the practice posture, and the slugs of related matters. You may name several counterparties. A watch-triggered matter may list an "unknown third-party infringer".

5. **Review and confirm.** The skill requires Claude to show you what changed and confirm before writing.

6. **Check the files.** The skill has Claude write `matter.md` from its template, seed `history.md` with a single "Opened" entry, and create an empty `notes.md`.

7. **Decide whether to switch.** Claude is told not to auto-switch to the new matter. It is to ask whether you want to, and the command is `/ip-legal:matter-workspace switch <slug>`.